**Runbook: turning off an optional Cloud KMS key setting for EFS**

This runbook is for operators of Enterprise Frontier Safeguards (EFS, in beta) on Google Cloud's Agent Platform who have turned off a project's Cloud KMS key setting. The same rules hold when you replace or remove a key, and for Cloud Storage buckets.

1. **Leave the key alone in Google Cloud.** Keep it working, and keep the access that you granted. Changing the setting doesn't end Anthropic's need for the key, because data is already stored.
2. **Retrieve the project's data controls.** Look for the key in `retired_keys`. An old bucket shows up in `retired_buckets`.
3. **If the key isn't listed yet, wait and check again.** The move to the retired list happens only after EFS has stopped using the key for new data.
4. **Record `expires_at`.** The key must stay usable until that time. Schedule any decommissioning for afterward.

Field spelling depends on the SDK language, which matters if your tooling is written in more than one. A Java or PHP service reads `retiredKeys`, `retiredBuckets` and `expiresAt`. A C# or Go service reads `RetiredKeys`, `RetiredBuckets` and `ExpiresAt`. All of these correspond to `retired_keys`, `retired_buckets` and `expires_at`.

As an example, a PHP admin tool finds the old key under `retiredKeys` and displays its `expiresAt` value. A C# tool that checks the same project finds that key under `RetiredKeys` and reads the time from `ExpiresAt`.